**Q: Does it matter where in Slack I tag Claude? It's the same assistant everywhere, isn't it?**

The place matters. In Claude Tag, where you start a thread determines three things: what Claude can reach, who else can pick the work up and which standing conventions apply.

In a team channel, Claude works with the channel's connections (tools an admin linked, like GitHub or Drive), everyone in the channel sees the work, and the team's channel memory applies. A channel with just you and Claude works the same way, visible to you and anyone you invite. In a one-to-one DM, Claude uses your own claude.ai connectors, only you see the work, and the conversation sits outside channel and workspace memory.